**What kind of work is Claude Sonnet 5.6 meant for?**

*Hi, I'm new to the Claude API. My team has a mix of jobs: fixing bugs, analyzing some data, and a small agent that calls tools. Does Sonnet 5.6 suit that?*

Yes, those jobs match its intended use. Anthropic built Claude Sonnet 5.6 (`claude-sonnet-5-6`) for well-scoped coding, agent, and enterprise workloads, meaning tasks with clear boundaries. The typical uses are bug fixes, targeted code generation, data analysis, content creation, visual understanding, and agentic tool use. All three of your jobs appear on that list: the bug fixing, the data analysis, and the agent that calls tools. If you later need to interpret images or draft written content, those are typical Claude Sonnet 5.6 uses too.